Setup went smoothly for a wine importer's second link between Claude and its customs-paperwork tool, installed as `mcp-tunnel-3`. Weeks later, a developer about to do maintenance wonders whether the custom name mattered only on installation day.

It still matters. When a new Claude Enterprise MCP tunnel stack has its own name, that name takes the place of `mcp-tunnel` in every step and command, in setup and afterward. The swap applies to the new install only, so commands for the original install keep `mcp-tunnel`. Where the name goes depends on the deployment tool:

| Tool | What carries the name |
| --- | --- |
| Helm | The release and the namespace |
| Argo CD | The Application and its namespace |
| Docker Compose | The deployment directory |

The importer's developer edits each copied command to say `mcp-tunnel-3` before running it.